**I ran a Claude effort comparison with the sample monolith-versus-microservices prompt and have a table of tokens and seconds. Is that enough to pick a level?**

Two things are still missing. First, the sample prompt is a placeholder. Token counts at each effort level (the setting for how many tokens Claude spends on a response) depend on the prompt and the model, so swap in real requests from your own app and run the comparison again on those.

Second, a table of tokens and time shows what each level consumed, while the replies show what you got for it. Read the answers from every level alongside the numbers. Runs also vary, so use many of your real prompts and compare averages instead of deciding from a single call.